**Can an individual Enterprise Frontier Safeguards feature, say `storage`, be `pending` or `rejected`? And what is this object called in the API reference?**

No. Those two values exist only at the top level. The `programs.efs` object on a Claude Platform user profile, which reports a customer's Enterprise Frontier Safeguards (EFS) status, has two layers:

- The overall `status` is `pending`, `active`, or `rejected`.
- Each entry under `features` has its own `status`, which is `active` or `inactive` and nothing else.

Only `active` appears in both sets. An approved profile's object looks like this:

```json
{
  "status": "active",
  "features": {
    "data_retention_exemption": { "status": "active" },
    "cmek": { "status": "active" },
    "storage": { "status": "active" },
    "human_review_exemption": { "status": "active" }
  }
}
```

In the API reference, look for `user_profile_efs_program` on `user_profiles`.